**Deciding on a spend cap before the session starts**

Adjusting a spend cap partway through a Claude Managed Agents session (beta) is possible at any time, and so is taking the cap away, provided the session began with one. The reverse move is unavailable: an existing uncapped session rejects a newly added cap with a 400 error. A developer who expects to want a limit therefore has to include it in the create call, through the session's `budget` field.